# How to join a Zoom Video SDK session from a Flutter app

The Zoom plugin is a Claude plugin for planning, building and debugging Zoom integrations. It is kept in the GitHub repository anthropics/knowledge-work-plugins under `partner-built/zoom-plugin`. Among its Video SDK examples for Flutter is the "Session Join Pattern", which lays out the join in four steps.

**Step 1: Sign the token on the backend.** The Video SDK session token is a JWT (JSON Web Token). In this pattern the backend signs it, so the backend's work comes before anything the app does.

**Step 2: Create the configuration in the app.** The app builds a `JoinSessionConfig` object and places the signed JWT in its `token` field. In the code below, the placeholder `<VIDEO_SDK_JWT>` marks where that value goes.

```dart
final joinConfig = JoinSessionConfig(
  sessionName: 'my-session',
  token: '<VIDEO_SDK_JWT>',
  userName: 'Mobile User',
  audioOptions: {'connect': true, 'mute': true},
  videoOptions: {'localVideoOn': true},
);
```

**Step 3: Call `joinSession`.** The app hands the configuration object to the join method and awaits the call. `joinConfig` is the only argument.

```dart
await zoom.joinSession(joinConfig);
```

**Step 4: Let the UI respond to events.** The pattern ends with the user interface reacting to session and user event callbacks. The minimal code in the example covers steps 2 and 3 only, so the token signing and the callback handling are named in the flow but are not shown as code there.